**Or sign in with Claude.ai: returning to Claude Enterprise**

**Or sign in with Claude.ai** takes a Claude Desktop user from the cloud provider back to Claude Enterprise in organizations where IT kept both available. The user chooses **Log out** from the account menu, clicks this option on the welcome screen, and signs in after Claude restarts. Earlier work is where it was left, and projects and scheduled tasks created with the cloud provider appear too. Chats and sessions started there need **Import…** in **Settings > Privacy > Import**. On that page the user also clicks **Add to memory** until **Notes from Cowork** disappears.